**Q: I'm new to regulatory work and trying out the clinical-trial-protocol skill from anthropics/healthcare. Once it finds earlier 510(k) devices, what does it actually write down about each one?**

A: For each predicate device, the skill's 510(k) Research Track (Step 2A.3b) gives Claude a fixed list to extract. Identification comes first: the K-number, device name and manufacturer, followed by the clearance date and the indications for use. Next are the technological characteristics, which the skill spells out as design, materials and mechanism. The last two items concern evidence. Claude records whether clinical data was required, what type it was and the sample size, and it notes the testing performed, whether bench, animal or human studies. Claude gathers this for 3-5 recent predicates from the FDA 510(k) Database.